**Q: I heard the Claude API can now pick up a turn where it left off. Is that generally available, or do I need to opt in somehow?**

The feature is Resumable Messages, which lets a later request resume a turn that paused, and it is in beta. Its beta header value is:

```
resumption-2026-10-08
```

Beta status also determines the legal terms. Anthropic provides Resumable Messages under your agreement with Anthropic, such as the Commercial Terms of Service, together with the Beta Services section of the Service Specific Terms. If your team reviews terms before adopting a feature, read both your agreement and that Beta Services section, since both apply to this beta.